**Writing types for a Managed Agents client. Which pagination names go in the query and which come back in the body?**

Most Claude Managed Agents (beta) list endpoints use five names.

Query parameters:
- `limit`: maximum items per page.
- `page`: an opaque cursor taken from a previous response.
- `order`: `asc` or `desc`, only on endpoints that support sorting.

Response fields:
- `next_page`: the cursor for the following page, `null` when no results remain.
- `prev_page`: the cursor for the preceding page, present only where backward pagination is supported. Currently that means `GET /v1/sessions` alone, and other endpoints leave the field out.

Some endpoints using this scheme also return a `has_more` boolean, so confirm the exact fields on each endpoint's reference page before finalizing a type.